Before launching his meal-planning app, Tomasz needs three kinds of email: a launch announcement, a sequence that greets new users, and order receipts. He is no designer, but he is particular about how things look.

All three are within the scope of the Migma plugin for Claude, which creates campaigns, welcome series and transactional emails. A preview of each email shows up directly in the conversation, so Tomasz sees the result where he asked for it. He has two ways to revise. He can request a change in plain language, such as a shorter headline on the second welcome email. Or he can open any email in Migma's visual editor and adjust it by hand until it looks the way he wants.